A backend developer at a logistics startup has been handed a new, very capable model and is unsure where it belongs in her agent. Should it handle every step, or weigh in only on the hard decisions and let other models carry the rest? Anthropic addresses that question in an on-demand webinar titled "Building on the Claude Platform: Claude Fable 5 and model orchestration patterns." The session gives developers a framework for two linked choices: how to use Claude Fable as an advisor, and when to delegate work out to other models. Model orchestration here means arranging several models so that each takes a part of the job. Because the webinar is on demand, she can watch it when she is ready to redesign the agent.